# Design note: where Cowork's admin controls stop

Each Cowork control for Claude Team and Enterprise organizations (those where Chat and Cowork are separate options) has a defined reach. This note records three boundaries that affect how an owner combines them.

**Connector approvals.** With **Allow "Always allow" for connector tools** off, Cowork grays out "Allow for all tasks" in its approval dialog, regardless of organization-wide tool policies that allow the tools. Always-allow preferences saved earlier for write tools are ignored, and members approve per task until the setting is on. Scheduled tasks lie outside this setting, as do tasks on a member's computer in Automatically approve mode. The gate can also reach further than expected: a read-only tool escapes it only if the connector annotates the tool as read-only, and because most custom connectors annotate nothing, all of their tools are gated.

**Network egress.** Cowork honors the organization's current network egress permissions, found in **Organization settings > Capabilities** under **Code execution** and meant to be reviewed before Cowork is enabled. Web fetch, web search, artifacts, and MCPs, including Claude in Chrome, aren't subject to them. An owner who wants web search off disables it in **Organization settings > Capabilities**, and one who wants Claude in Chrome off disables it in **Organization settings**.

**Endpoint detection and response.** An admin can place the organization's EDR sensor inside the virtual machine that local sessions use on the user's computer, which sends VM activity to the security team's existing console. The feature is in beta on macOS and Windows, and sessions in the cloud fall outside it.